**Q: Our Enterprise admin says the Scheduled tasks toggle is on, yet I still can't use scheduled tasks in Claude Code. What else could be missing?**

Check your role. If your Enterprise organization manages your access with custom roles, you also need a role that includes the scheduled tasks permission. The organization-wide toggle at **Organization settings > Capabilities > Remote sessions** isn't sufficient in that case.

Ask an Owner to go to **Organization settings > Roles** (claude.ai/admin-settings/roles) and add the permission in the **Remote sessions** section of a role you hold. Cloud scheduled tasks in Claude Code, formerly called routines, are in research preview on Enterprise plans too, so their behavior and limits may change.